**Running my own Kubernetes, not a cloud-managed one. Which runtime do Claude Managed Agents sandboxes use, and what if my nodes can't do gVisor?**

With `platform` set to `generic` in `cma-values.yaml`, self-hosted Claude Managed Agents expects your cluster to have a RuntimeClass for gVisor or some other sandboxed runtime. You give the chart that RuntimeClass's name in `runtimeClass.name`.

A fallback exists for nodes that can run neither gVisor nor Kata: sandboxes can run under `runc`. The option covers Amazon EKS, AKS and generic clusters alike. It costs you isolation, because sandboxes under `runc` share the kernel of the node they run on.